# Questions about the MCP Community Moderator role

A Community Moderator enforces the Code of Conduct of the Model Context Protocol (MCP) project, using moderation tools on Discord and GitHub Discussions. The role requires Member status and runs parallel to the technical roles.

**Who appoints a moderator?**
One Core Maintainer or Lead Maintainer sponsors the candidate, and the approval comes from that sponsor. No second sponsor is needed.

**Where do moderators sit in the escalation path?**
They are the first stop for a Code of Conduct violation. A Core Maintainer is the second stop, and the response time is immediate.

**Should a vulnerability be taken to a moderator?**
No, security has its own route. A vulnerability is first reported through a private advisory. After the report exists, maintainers escalate internally to a Core Maintainer and then to a Lead Maintainer, also with an immediate response time.

**Can a conduct violation cost someone their role?**
Yes. An MCP project role may be revoked for Code of Conduct violations, and also for sustained non-participation, following appropriate review. Core Maintainers may remove a moderator for such violations or for failing to uphold moderation standards.

**How does a moderator leave voluntarily?**
The same way as any role-holder, and for any reason. They inform the WG Lead (working group lead), IG Facilitator (interest group facilitator), Maintainer or Core Maintainer they work with, pass on their open work, and move to emeritus status.

**What remains after stepping down?**
Recognition in `MAINTAINERS.md` and release notes remains. Duties and privileges end, since emeritus role-holders hold neither.